**Usage tier and the monthly spend limit (Claude API)**

The usage tier of a Claude API organization controls two limits. One is the rate limit, and the other is the monthly spend limit. As the organization progresses through the tiers, which happens automatically from Tier 1 to Tier 4 when it reaches certain thresholds while using the API, its monthly spend limit goes up. A single tier value is behind both constraints.